**Working out which hostnames were added or removed**

Devon is writing a small script that posts a chat message whenever his university department's list of permitted domains for the standalone Claude Science desktop app changes. His first draft treats the new value as "domains just added" and announces the entire list every time.

The script reads `claude_science_network_allowlist_changed` entries from `ClaudeOrganizationSettingsUpdated` activities in the Compliance API feed (`GET /v1/compliance/activities`). In that entry, `previous_value` and `current_value` each hold the organization's complete saved allowlist, including built-in and custom domains alike. Every item is a lowercase hostname, optionally prefixed with `*.`.

```json
{
  "type": "claude_science_network_allowlist_changed",
  "previous_value": ["data.example.org"],
  "current_value": ["data.example.org", "*.example.edu"]
}
```

Devon therefore has to subtract one array from the other to find additions and removals. Either field can also be null, meaning no list was saved.